Tanner Jones, CEO of Vulcan Technologies, argued in November 2025 that programming skill is not the requirement for using Claude Code well: "If you understand language and you understand critical thinking, you can use Claude Code well." He thought people who studied humanities might have some marginal benefit, since language is the medium for communicating with AI. In his view, prompts may execute better when their author has a great command of language and is good at well-organized ordinal lists, nested bullet points and well-thought-out processes.